# Code review: matchers in a Claude Code hooks file

A teammate submitted this configuration. In Claude Code hooks, `matcher` filters when a group of handlers fires.

```json
{
  "hooks": {
    "PostToolUse": [
      {
        "matcher": "Edit.*",
        "hooks": [{ "type": "command", "command": "/path/to/lint-check.sh" }]
      }
    ],
    "Stop": [
      {
        "matcher": "Bash",
        "hooks": [{ "type": "command", "command": "/path/to/report.sh" }]
      }
    ]
  }
}
```

**Comment 1: `Edit.*` is broader than it looks.** Claude Code chooses how to evaluate a matcher from its characters. `"*"`, `""`, or no matcher means every occurrence. A value made only of letters, digits, `_`, `-`, spaces, `,`, and `|` is an exact string or a list split on `|` or `,` (`FileChanged` and `StopFailure` use a narrower set). Any other character makes it an unanchored JavaScript regular expression. `Edit.*` takes that last path, and `RegExp.prototype.test` accepts a match anywhere, so `NotebookEdit` triggers it too. Use `^Edit$` for a whole-string match.

**Comment 2: file writes are missed.** On `PostToolUse`, as on `PreToolUse`, `PostToolUseFailure`, `PermissionRequest`, and `PermissionDenied`, the matcher is checked against `tool_name`. To lint whenever Claude writes or edits a file, use `Edit|Write`. Had the goal been MCP tools, `mcp__.*` is a broad pattern and `mcp__memory__.*` narrows to the `memory` server.

**Comment 3: the `Stop` matcher does nothing.** `Stop` has no matcher support, so the field is silently ignored and `report.sh` runs on every occurrence. The same holds for `UserPromptSubmit`, `PostToolBatch`, `TeammateIdle`, `TaskCreated`, `TaskCompleted`, `WorktreeCreate`, `WorktreeRemove`, `MessageDisplay`, and `CwdChanged`. Remove the field so readers don't assume a filter exists.